At a freight brokerage, Kenji reviews a colleague's Terraform change for their Managed Agents agent on Amazon Bedrock. The custom tool is called `carrier_search`, but the new allow list spells it `Carrier_Search`, and he asks whether capitalization matters. It does. In the Anthropic Terraform provider's `anthropic_beta_bedrock_agent` resource, `web_fetch.url_sources.client_tool_results` controls which custom tools' results contribute URLs that `web_fetch` may fetch. Every entry in its `only.tools` or `except.tools` list has a required `name` string, and that name is compared exactly, so upper and lower case letters are different. `Carrier_Search` therefore does not name `carrier_search`, and each listed name must be a custom tool in the same `tools` array. Kenji asks for this correction:

```terraform
client_tool_results = {
  only = { tools = [{ name = "carrier_search" }] }
}
```